**Q: Why does AI keep giving me textbook-level advice that ignores my actual project? And do I really have to re-explain my lab every time?**

Generic answers are what AIs tend to give when they lack context about your work, as the Claude Academy course AI Fluency for Scientists (beta) explains. Its part titled "Give AI the context and goals it needs" covers what an AI has to know to be helpful and how to make that context persist between sessions, so the repeated explanations can stop. The intended result is an AI that already knows your research, your methods and your goals. You also finish that part with five experiments to try with it.